**When tool search pulls in a new tool definition, doesn't that alter the prompt and kill my cache anyway? It sounds like changing tools under another name.**

The difference is how the definition arrives. With tool search on the Claude API, Claude searches your full tool set and loads only the schemas relevant to the current request. Those definitions are appended to what is already there. Nothing is swapped out, so the existing prefix is preserved and the prompt cache stays valid.

Adding or removing tools yourself mid-session does invalidate the cache, and tool search is the workaround for that constraint. It also means a large catalog of schemas doesn't have to sit in context from the first turn.